Every weekday morning, Tomás, an operations analyst at an online shop, starts the same agent by hand. He picks where it runs, supplies its credentials, pastes in the same opening instruction and waits for the order summary. He would like the whole setup saved once so the agent can run without him.

Claude Managed Agents, in beta on the Claude API, has an object for this: the deployment. A deployment is a configured instance of an agent, and it binds that agent to everything required for autonomous running. That means an environment, credentials and initial events, plus a schedule if one is wanted. The schedule is optional, so a deployment can exist without one. For Tomás, each manual step has a counterpart: the environment, the credentials, his pasted instruction as an initial event, and his morning routine as the schedule. The API represents a deployment as a `BetaManagedAgentsDeployment` object.